**Q: I heard Claude's vulnerability detection double-checks its own results. True?**

True. Anthropic says a separate triage pass re-verifies every finding to help reduce false positives. Its wording is "help reduce," which stops short of promising none. For the detection step itself, Anthropic says Claude reads source code the way a researcher does, reasoning about reachability and exploitability: whether the flawed code can be reached and whether it can be abused. Anthropic claims this catches vulnerabilities that static tools often miss. Vulnerability detection is available in Claude Security, Anthropic's product for finding and fixing vulnerabilities, and as the open-source Vulnerability detection agent.